Run the command below for a profile called `work` that has never signed in, and the `ant` CLI for the Claude API leaves two files behind:

```bash
ant auth login --profile work
```

The credentials go into `credentials/work.json`. Because this is the profile's first sign-in, `configs/work.json` is created too. A profile is the name that a sign-in is kept under, which is why both files carry it. To find the stored credentials, look under `$ANTHROPIC_CONFIG_DIR`, whose default is specific to your operating system.